**Why an export holds only sessions and project instructions**

Some exports from Claude Desktop on third-party (3P) contain nothing but sessions, their files, and project names and instructions. That happens when the administrator has set `allowedOrganizationUuids`. Without that key, the zip file also carries project files, memory, scheduled tasks, saved skills, uploaded plugins, some app preferences, designs, and slide decks. A full export further includes each local MCP server's command, arguments, and environment variable names, plus the paths of the other folders used by projects and of the folders and files used by scheduled tasks.